Someone new to MCP Apps can see how one looks and behaves by connecting an example server through a configuration file. The file is `claude_desktop_config.json`, reached in Claude Desktop by opening **Settings > Developer** and clicking **Edit Config** after installing the app and signing in. Once an example server's entry is in the file, saving it and then restarting Claude Desktop connects the server.